**Which way round are `from` and `to` in a fallback block?**

*New to TypeScript unions and to the Claude API. I want to print the two model names from a `fallback` block. How do I get at them, and which is which?*

`from.model` is the model that declined, and `to.model` is the one that continued. Response content is a mix of block types, so test `block.type` first to narrow to the fallback variant:

```typescript
for (const block of response.content) {
  if (block.type === "fallback") {
    console.log(`declined: ${block.from.model}, continued: ${block.to.model}`);
  }
}
```

Here `response` comes from `client.beta.messages.create` with the beta `fallbacks` parameter, for example on a `claude-fable-5-2` request. Expect one block per model that ran and declined this turn. Sticky turns contain no such block.